**How detailed is the balance sheet supposed to be in Anthropic's initiating-coverage skill?**

Fairly detailed. The initiating-coverage skill belongs to the equity-research plugin in Anthropic's anthropics/financial-services GitHub repository. Step 6 of its Task 2 (Financial Modeling) tells Claude to create a full balance sheet with 35-45 line items. The template lays out nine year columns. Four are actual years, 2021A through 2024A, and five are estimated years, 2025E through 2029E. The balance sheet is one of the six essential tabs of the Excel model that Task 2 produces, alongside Revenue Model, Income Statement, Cash Flow Statement, Scenarios and DCF Inputs.